An IT administrator gets a question from a junior account executive who wants Claude to find the thread about a vendor contract. The employee asks whether linking his work email means Claude will be able to search everyone's mail at the company, including the chief executive's.

It won't. A connector, the link between Claude and an outside service such as Gmail, lets Claude see what the connecting user sees. Claude can only access data that this person has access to. Connecting his work email therefore gives Claude access to his own inbox and not the CEO's. The limit also shapes what he can ask for: Claude can look for the vendor contract thread in his mail, but a message that he has no access to is out of Claude's reach through his connection too.